**Paused thinking block has no signature**

*Claude API, thinking plus Resumable Messages. Turn paused mid-thinking, and the partial `thinking` block has no signature. Bug?*

That's expected. When a request enables Resumable Messages (beta, header `resumption-2026-10-08`), a turn can pause before Claude has finished a block. If the unfinished block is a `thinking` block, it carries no signature while it is incomplete. The signature arrives when the block completes.

So a missing signature on a partial `thinking` block doesn't mean the response is damaged. If your validation requires a signature on every `thinking` block, apply that check only to complete blocks, and resume the turn to let the unfinished one complete.